**Finding the bookends in a theater's job feed**

A touring theater company has an agent rebuild lighting cue sheets for forty venues as one background job. The developer sees several kinds of job messages and can't tell which ones mark the start and the finish.

In Claude Managed Agents (beta), that job is a workflow run: one execution of a program the agent wrote to run many agents. Two events enclose it. `workflow_run.created` opens the run, and `workflow_run.status_ended` closes it. The run counts as open throughout that span, whether it's running or idle.

The other events describe the middle:

- `workflow_run.status_running`: work started or resumed.
- `workflow_run.status_idle`: the run paused.
- `workflow_run.phase_started` and `workflow_run.phase_ended`: a phase (a named stage) was entered or closed.
- `workflow_run.error`: an error was reported.

The developer adds a run to the open set on `created` and removes it only on `status_ended`.